Up to 100 specific Workspaces can be looked up by ID in the Anthropic Terraform provider by passing their IDs, as a List of String, to the `ids` argument of the `anthropic_workspaces` data source. Naming an ID does not guarantee that it appears. A Workspace that the caller can't list is omitted, and the `include_archived` and `include_default` settings continue to govern archived Workspaces and the default Workspace. Passing `ids = []` selects no Workspaces at all.